**The old sandbox image after a Kubernetes upgrade**

The sandbox image from the previous release of self-hosted Claude Managed Agents has to remain in your registry after an upgrade on Kubernetes. Some existing sessions continue to use it. The new images are a separate set: build and push them from the new release's archive, and tag them with that release's number, such as 0.20.0 when upgrading to release 0.20.0.